Getting from net income to operating cash takes six adjustments. D&A, from the D&A schedule, and stock-based compensation, from the income statement or assumptions, are added. The change in the deferred tax asset (ΔDTA), from the net operating loss schedule, is subtracted, because an increase in that asset is treated as a use of cash. From the working capital schedule, ΔAR (accounts receivable) and ΔInventory are subtracted and ΔAP (accounts payable) is added. The result is CFO, cash from operations, as defined in the formula reference of the 3-statement-model skill in Anthropic's anthropics/financial-services repository.